To preview or place a trade on Coinbase, a user must go to the Coinbase app, even when the account is visible inside Claude. The limit covers both steps: previewing a trade as well as placing one. The reason is the access level of the integration that shows Coinbase account and market data in Claude. That integration, the Coinbase connector from the Claude marketplace on claude.com, is read-only.